Beatrice is the IT administrator at a company on an Enterprise plan. She has required one particular way of signing in to Claude Code, and she wants to know whether the rule covers developers who work in their editor or through code, and not only those at a command line.

The setting involved is the Enterprise `forceLoginMethod`. Claude Code 2.1.212 changed it to be enforced beyond the terminal, for these logins as well:

- the VS Code extension
- the SDK
- `setup-token`
- `install-github-app`

Before that release, enforcement covered just the terminal. From 2.1.212, the login method that Beatrice has set in `forceLoginMethod` applies to all four additional routes too. She can tell developers who sign in through the VS Code extension, for example, that the same requirement reaches them.